Her grader returns the word `"pass"` or `"fail"` for each case, which seemed natural for a Claude tool that converts knitting patterns between notations. The eval finishes, but the report built by the claude-api skill shows no scores.

The report expects the runner's `grade` output as a `{metric_id: number}` dict, meaning each metric's id mapped to a numeric score:

```json
{"stitch_count_correct": 1}
```

Any other shape breaks the display. In the full viewer, the Eval table puts dashes where declared metric columns should have numbers. In the lite report, the column is blank. A blank column in the lite report has a second possible cause: every rep (repeated run of a case) ended with a non-ok `status`. She should therefore look at both the shape of `grade` and the `status` values. After changing the grader to emit the dict, she rebuilds the report.